**What do I return when Claude calls `read_console` or `read_network` in the browser use tool?**

Both calls return plain text with one line per entry. In the Claude API's browser use tool (`browser_toolset_20260801`), `read_console` reports a tab's console entries, where each line carries a log, a warning, or an error. `read_network` reports the tab's network requests, and each line gives the method, URL, status, MIME type, and timing.

Each read covers the entries accumulated since the previous read of that tab, so your executor (the code that runs the calls against your browser) tracks this per tab. Both members are disabled by default, and you turn them on through `configs`:

```json
{
  "type": "browser_toolset_20260801",
  "configs": {
    "read_console": { "enabled": true },
    "read_network": { "enabled": true }
  }
}
```